Before approving a design, a solutions architect at a lender asks his team which regulatory matters should be built into their autonomous AI system and not patched on afterward. Nobody has a list.

A starting list appears in "Building AI agents for financial services," which Anthropic published on October 30, 2025. The article names some regulatory considerations that need to be part of an agent's architecture. One is SOC 2 and PCI DSS compliance for the workflows in which AI processes data. Another is evidence-based validation that the agent's risk assessments are accurate. The third is the documentation required for audit trails, the records of the decisions that the AI made. The article offers these as some of the considerations, so the architect can treat the three items as a minimum to check and not as a complete inventory.